**Which services get read-only tools with no approval prompt?**

In the Claude tab of Claude Desktop on 3P 20.3155.0 or later, a tool runs unprompted when it has no `toolPolicy` entry, its MCP server marks it read-only, and the server is a recognized one. These include:

* **Microsoft 365**: the local connector and the remote connector at `microsoft365.mcp.claude.com`. From 20.12914.0, a self-hosted server can also qualify under naming conditions.
* **Google**: Google's own servers for Gmail, Calendar, Docs, Drive, Sheets, and Slides.
* **Vendor-run servers**: Asana, Atlassian, Box, Canva, Figma, HubSpot, Intercom, Linear, monday.com, Notion, and Slack.

Descript's and Granola's servers are partial cases, where only some read-only tools skip the prompt.